`claude mcp` commands, `claude mcp list` among them, can work from an out-of-date stored copy of your Enterprise Admin Console settings. Where a computer's managed settings name your organization, these Claude Code commands can ignore the `allowedMcpServers` list in your console JSON. `claude mcp add` can then refuse a local server from that list while **Allow local MCP servers** is off. Setting `enforceAnthropicSignIn` in the computer's managed settings makes the commands download your settings first. Don't set that key on a computer that also runs Claude Desktop on your provider.